**Where automated MCP Registry publishing is defined**

To have GitHub Actions publish an MCP server to the MCP Registry automatically, a developer begins by adding a workflow file to the project that holds the server. That file describes the trigger and the jobs that authenticate and publish. Its place is the server project directory, at the path `.github/workflows/publish-mcp.yml`. Keep in mind that the registry is in preview, so breaking changes or data resets may happen before general availability.